**Can `user.message` be sent mid-approval? (Claude Managed Agents)**

`user.message` is accepted by a Claude Managed Agents session that was created with async tools even when the session is idle at `requires_action`, waiting on the client. A `system.message` can come after it in the same request. Timing is loose: the agent might answer before or after the open calls end. The reply might also be held until a script (started by the agent to make tool calls) gives output, or never show up as an `agent.message`. Except after some stops, the message neither answers nor cancels a call.

```python
message = {"type": "user.message", "content": [{"type": "text", "text": "What is left to do?"}]}
client.beta.sessions.events.send(session.id, events=[message])  # Python SDK
```